**What SEP-2484 changes in the MCP SEP lifecycle**

SEP-2484, a Final proposal created on 2026-03-27, adds a conformance test requirement to the `Accepted → Final` transition for Model Context Protocol (MCP) Standards Track SEPs. An SEP is a numbered proposal for MCP. When a Standards Track SEP changes observable protocol behavior, it may not be marked `Final` until a conformance scenario that covers its normative requirements has been merged into the conformance repository, together with a traceability file linking those requirements to checks or exclusions.